# Design Note: Treating AI Access as a Stack

**Context.** Claude Academy's tutorial "Building AI-fluent organizations" describes three levers that act as a single system: the mindsets people hold about AI, the AI-related skills they can apply to complex tasks, and the access they have. This note covers access, defined as what people can use, from models through to enabled features.

**Why access needs its own planning.** An organization has more direct control over access than over the other two levers. There is also a hard dependency: good mindsets and strong skills can't compensate when access is missing.

**Structure.** Access is a compounding stack of four layers, and each one complements the rest.

| Layer | What it is |
|---|---|
| Models | The first layer: which models people can reach and how capable those models are |
| Harnesses | The scaffolding around a model, for example agents and tool permissions |
| Surfaces | The places AI shows up, ranging from a chat window to the tools people already work in |
| Features | What is switched on, for example memory, projects or connections to the organization's data |

**First step.** To open the subject with one team, check what information the organization's AI tools can reach. Connections to data belong to the features layer, so that layer is a natural place to look.

**Scope.** Access remains one part of an interconnected system, so a plan for the stack belongs in a strategy that also addresses mindsets and skills.